When `ant apply` reads a Markdown resource file, it puts the prose into a text field of the Claude API resource. One kind has no such field, and a Markdown file for it is rejected if it includes prose. That kind is the vault, normally written as YAML under `vaults/` with a `display_name`, optional `metadata`, and nothing else. Support for these files begins with version 1.34.0 of the `ant` CLI.